**Q: Our data-analysis assistant on Claude Sonnet 5.6 builds up a big cached history. A teammate says lowering reasoning effort midway always throws that cache away. True?**

That holds only if you edit the request's top-level `effort`, which invalidates the messages cache. The Claude API also has a per-message form that avoids this: append a system message with empty content and an `output_config`, under the beta `mid-conversation-output-config-2026-07-01`.

```json
"messages": [
  ...history,
  {"role": "system", "content": [], "output_config": {"effort": ...}}
]
```

Leave the top-level value as it was. The new effort applies to later turns. Claude Sonnet 5.6 supports the form, along with Claude Sonnet 5.5, Opus 5, 5.5 and 5.6, Fable 5.1 and 5.2, Mythos 5.1 and 5.2, and Haiku 5.5 with thinking on. Availability also varies by platform.